An escape room company measured better puzzle-controller code at `max` effort and wants to stay there, but Claude Fable 5.1 thinks a long while before each file appears.

Anthropic provides a note for long outputs at `xhigh` or `max` effort that makes thinking much shorter on prose and code requests. Append it to the end of the user message. Its `[max_tokens]` placeholder must be replaced with the request's real `max_tokens` value, shown here as 64,000. That value should still leave room for both thinking and reply.

```text
Everything produced in one reply, including any reasoning or drafting done before the reply, counts toward a single limit of about 64,000 tokens. If that limit is reached before the reply is finished, the person receives a cut-off response and has to start over. Composing an entire output or deliverable in full as reasoning and then again as a reply would double the length of the turn without improving the result, so don't do that.

Instead, when the person has asked for a long or effort-intensive deliverable such as a multi-section document, a large table or dataset, or a complete code file, spend extra effort on understanding the request, checking the inputs the answer depends on, settling the structure and other difficult decisions, and otherwise using the reasoning space to reason and the output space to write an output. Usually it is not needed to draft an output multiple times.
```